**We invite outside collaborators by email to comment on our Claude artifacts. Can I tell their activity apart from our own people's? Some older events don't seem to have any flag.**

Use `actor_outside_organization` on the `claude_artifact_commented` activity from the Compliance API endpoint `GET /v1/compliance/activities`. This optional boolean is true when the person who acted belongs to a different organization than the one that owns the artifact. Someone invited by email who accepted commenter or editor access is the typical example. Older events don't include the field, which explains the gaps you noticed. Treat a missing value as false.